To react only to interrupts from a particular origin in Claude Code, give the hook a `matcher` equal to a `source` value, as in `"matcher": "user"`. Deleting the `matcher` line makes the hook fire for all sources. `source` is one of three fields specific to the `Interrupt` event, which runs when an interrupt ends Claude's turn in the main conversation. The other two are `reason` and `via`, and `via` is optional. They accompany the common input fields, and the event needs Claude Code v2.1.335 or later.